An engineer tuning a contract-drafting agent on Claude Managed Agents wants to know which steps use the most tokens and how much input is read from cache. Session-wide totals hide that detail.

The `span.model_request_end` event supplies it through `model_usage`, a field meant for cost tracking and efficiency analysis:

```json
{
  "type": "span.model_request_end",
  "id": "sevt_456",
  "is_error": false,
  "model_request_start_id": "sevt_123",
  "model_usage": {
    "cache_creation_input_tokens": 0,
    "cache_read_input_tokens": 6656,
    "input_tokens": 3571,
    "output_tokens": 727
  },
  "processed_at": "2026-04-07T04:11:32.189Z"
}
```

The four counters are `cache_creation_input_tokens`, `cache_read_input_tokens`, `input_tokens` and `output_tokens`. In this example the request read 6656 tokens from cache, wrote none to it, and produced 727 output tokens. Alongside them, the event carries `is_error`, `model_request_start_id` and the `processed_at` timestamp. Logging one row per event gives the engineer a request-by-request table that can be sorted by tokens, ordered by time or filtered for errors.